# Design note: two fetches during Claude Code worktree creation

Creating a worktree (a separate working directory on its own branch) can make Claude Code contact the remote in two different ways. Both fetches follow one rule: they never wait for input in your terminal. A request from git or ssh for a password, a key passphrase, or confirmation of a new SSH host makes the fetch fail. What happens after the failure is where they differ.

## The default-branch fetch degrades

This fetch belongs to the `"fresh"` value of the `worktree.baseRef` setting, the default, which bases worktrees on the remote's default branch. To keep `origin/HEAD` current, Claude Code fetches that branch if the repository's last fetch is more than 24 hours old. Creation continues after a problem:

1. On a failure or timeout, the worktree starts from the ref cached locally.
2. If `origin/HEAD` has no cached copy and can't be fetched, or the repository has no remote, the worktree starts from the current local `HEAD`.

A passphrase-protected key can therefore leave a `"fresh"` worktree behind the remote.

## The pull request fetch stops

The second fetch runs when `--worktree` receives a pull request or merge request reference, as in:

```bash
claude --worktree "#1234"
```

A failure here ends the command, and Claude Code exits with this message:

```text
Error creating worktree: Failed to fetch PR/MR #<number>
```

To avoid it, put the key in `ssh-agent`, since a key held there still works, and run `git fetch` by hand one time before starting so that a new host is recorded.